**Briefing for reviewers: reading `TRANSFORMATION_NOTES.md`**

Every module rewritten by the `modernize-transform` command of the code-modernization plugin for Claude Code comes with a notes file, written in Step 4 at `modernized/$system/$module/TRANSFORMATION_NOTES.md`. A reviewer should find these parts in it:

- a mapping table, per behavior, from legacy file:lines to target file:lines;
- deliberate deviations, each with its rationale;
- what was not migrated, such as dead code and unreachable branches, and why;
- the canary result and the executed-case count;
- follow-ups for the next dependent module.

Two of these entries show how much the tests proved. The executed-case count is the number Claude reports as `equivalence cases executed: N`. Zero means nothing was proved, and a suite that passes only because everything was skipped does not count as green. The canary line reads `Canary: <the change> → <N> tests failed`. It records a temporary, deliberate break in the new code, for instance a flipped comparison, a threshold moved by one or a different rounding mode, which Claude undoes after confirming that at least one test went red. Had none failed, the tests would not be pinning the behavior, and Claude is told to strengthen them before continuing.

In the same step, Claude shows one representative behavior with the old and new code side by side:

```
diff -y --width=160 <(sed -n '<lines>p' <legacy file>) <target file>
```

The chosen range must never carry a credential. Any credential-like literal in the notes is masked, since the notes live in `modernized/` and get committed.